**How to migrate a no-thinking workload from Claude Sonnet 4.6 to Claude Sonnet 5**

These steps apply to Claude API requests that ran on Claude Sonnet 4.6 without thinking, meaning the model produced no reasoning ahead of its response text.

1. **Start from your current prompts.** Claude Sonnet 5 does well out of the box on prompts written for Claude Sonnet 4.6, and it is particularly strong at coding and agentic tasks.

2. **Account for the new thinking default.** A request that omits the `thinking` field ran without thinking on Claude Sonnet 4.6. The identical request on Claude Sonnet 5 runs with adaptive thinking, in which the model emits thinking blocks when it is triggered to reason.

3. **Decide whether to keep thinking.** For workloads that previously had thinking off, try leaving it on and lowering the effort parameter, the setting that trades intelligence against token spend. To switch thinking off completely instead, send:

   ```text
   thinking: {type: "disabled"}
   ```

4. **Revisit `max_tokens`.** This value is a hard ceiling on total output, and thinking counts toward it together with the response text. A limit sized for response text alone now has to cover both.

5. **Allow for the tokenizer.** Claude Sonnet 5 has a new tokenizer that yields approximately 30 percent more tokens for the same text, with the exact figure varying by content and workload shape. A `max_tokens` value tuned on Claude Sonnet 4.6 might therefore cut off output of equivalent length.